A developer is building a release assistant for a small software team. A deploy has been running for 10 minutes, a user asks how far it got, and then the user cancels it. The first design simply blocks the chat box until the agent finishes, which leaves the user with nothing to do but wait.

Claude Managed Agents covers this case with async tools. In a session with async tools, the client can keep working with the session while the agent's scripts and tool calls are open. It can send a message, get a report, end work early, or reconnect after losing its connection. The developer needs a session and a client that answers the session's tool calls. Managed Agents is in beta, and it uses the beta header `managed-agents-2026-04-01`.